Student Ramp, Semester Handoff and Supervisor Review Queue are agents in the `legal-clinic` plugin of Anthropic's Claude for Legal repository. Student Ramp handles semester onboarding with clinic procedures, a tool walkthrough and practice exercises. Semester Handoff is described as "the mirror of ramp" and produces end-of-semester case handoff memos. Supervisor Review Queue is the professor's review queue, and it applies when formal review supervision is configured.

```
/legal-clinic:ramp
/legal-clinic:semester-handoff
/legal-clinic:supervisor-review-queue
```